`DrillMethod` is the query that tres-rollup-rules, a skill in the TRES Finance plugin for Claude Code, runs for each significant sub-transaction group to break it down by method.

```graphql
query DrillMethod($ts_Gte: DateTime, $ts_Lte: DateTime, $belongsTo_In: [ID], $asset_In: [ID], $balanceFactor: Float) {
  subTransaction(
    timestamp_Gte: $ts_Gte, timestamp_Lte: $ts_Lte,
    belongsTo_In: $belongsTo_In, asset_In: $asset_In, balanceFactor: $balanceFactor,
    excludeRollups: true,
    groupBy: ["tx__method_id"],
    aggregations: [
      { field: id, function: COUNT, alias: "count" },
      { field: amount, function: AVG, alias: "avgAmount" },
      { field: amount, function: MAX, alias: "maxAmount" }
    ]
  ) {
    groupedAggregations { groupKey results { alias value } }
  }
}
```

The same shape can optionally be repeated with `groupBy: ["type"]` to see whether one sub-transaction type dominates the group. That repeat is useful only when a rollup rule filtered by `subtxType` is intended.